**GKE already took us past 1.36.3-gke.1767000 and our sandboxes still use `v1alpha1`. To upgrade self-hosted Claude Managed Agents, I just run `helm upgrade` on both charts as the upgrade guide says, right?**

That's right for only one chart. When you combine a release upgrade with the Agent Sandbox `v1beta1` migration on GKE 1.36.3-gke.1767000 or later, upgrade the server chart (`cma-server`) first. For the sandbox chart (`cma-sandboxes`), skip the upgrade guide's `helm upgrade` and follow the migration path for your GKE version.

There are two such paths. From 1.36.3-gke.1767000 up to, but not including, 1.37.2-gke.1325000, hold automatic upgrades and move to `v1beta1` immediately. On 1.37.2-gke.1325000 or later, GKE removes `v1alpha1`, so you recover the cluster and don't start with the move.